**If a quarterly report leaves a figure out, wouldn't it be best for the sub-agent to fill it in from what it already knows about Apple?**

The sample prompt in the Claude Cookbook recipe "Using Haiku as a sub-agent" says the opposite. That prompt was generated by Claude Opus 5.5 for the Claude Haiku 5.5 sub-agents, the model calls that each read one Apple earnings document. It limits them to what their own document states and supplies a fixed phrase for gaps:

```
Extract only information stated in your document. Do not estimate or use outside knowledge. If something is missing, write "Not reported in this document."
```

The same prompt applies this to full-year filings too: if only annual and year-to-date figures appear, the sub-agent should label them as such and not derive Q4 values itself.